**How to prepare before running `claude mcp add --web` in Claude Code**

This command registers a remote MCP (Model Context Protocol) server as a connector on your claude.ai account. It requires v2.1.330 or later on Pro, Max, or Ultra, and v2.1.332 or later on Team or Enterprise. Each check below matches a message that stops the command.

1. **Confirm that feature-flag fetching is on.** Without it you get `--web is off here` or `--web isn't available with`. Turn fetching back on if you were the one who turned it off. Otherwise, as on a third-party provider or a Claude apps gateway, add the server to your Claude Code configuration with `--transport http`.

2. **Make sure Claude Code can read your connectors.** You need an active claude.ai login, connectors that aren't turned off, `CLAUDE_CODE_SAFE_MODE` unset, and a network that allows claude.ai. These are the checks for `Claude Code couldn't read your claude.ai connectors`. For `Claude Code couldn't reach claude.ai`, retry, then examine your connection.

3. **Know whom to ask about policy.** Your administrator adds the server to the managed configuration after `Your organization manages this computer's MCP servers`. For `Your MCP settings or your organization's policy don't allow`, check `deniedMcpServers` and `allowedMcpServers` or ask the administrator. An Owner is the person to ask after `turned off by your organization's connector settings`.

4. **Strip secrets from the URL.** For `That address looks like it has a secret`, remove the secret and retry, or follow the message to claude.ai/customize/connectors.

5. **Pass two arguments only, name first.**

```bash
claude mcp add --web notion https://mcp.notion.com/mcp
```

If you see `--web takes only a name and an https address`, delete the options it names, or replace `--web` with `--transport http`.